**Telling SCIM groups apart from the others**

*Claude API, `/v1/compliance/groups`. Is there a field that shows where a group came from?*

Yes, `source_type`. Every group object returned by List Compliance Groups (`GET /v1/compliance/groups`) carries this string, which says how the group was created. It has two possible values, `direct` and `scim`. In Anthropic's example response, the group was created through SCIM:

```json
{
  "id": "rbac_group_012rppKaSVsmTo6NqRDXQXNF",
  "name": "Engineering Team",
  "source_type": "scim"
}
```

The endpoint's query parameters are `limit`, `name_prefix` and `page`, and none of them selects on `source_type`. To separate the two kinds of group, read the field on each object in the response's `data` array.